Before letting her finance team use an assistant to draft database queries, controller Hannah wants to know what happens between the request and the result. The `/write-query` skill in Anthropic's Data Analyst plugin (repository anthropics/knowledge-work-plugins) lays out a workflow of six steps. Claude first understands the request. Second, it determines the SQL dialect. Third, it discovers the schema, meaning the tables and columns, but only if a data warehouse is connected. Fourth, it writes the query. Fifth, it presents the query. Sixth, it offers to execute it, which again depends on a connected warehouse. If Hannah's team has no warehouse connection, the schema discovery step and the offer to run the query fall away, and her analysts get a query ready to copy and paste for themselves.